**The Eno.vn plugin for Claude Code**

Eno.vn is a plugin listed in the Claude plugin marketplace. It takes its name from eno.vn, a marketplace in Vietnam, and it brings that marketplace into Claude Code. Its listing describes three broad uses: searching eno.vn, answering one's chats and offers, and running an eno.vn shop.

*Connection and sign-in.* The plugin reaches the marketplace through an MCP (Model Context Protocol) server, and that server is hosted by eno.vn. A user signs in with an eno.vn account. No API key is involved.

*Range of tasks.* Both sides of the marketplace are covered. Someone who is shopping can look for listings to buy or to rent. Someone who is selling can post listings, edit them and sync a catalogue. The plugin also reads performance figures, namely views, leads and ad results, and it manages webhooks, which are automatic notifications that one system sends to another.

*Contents.* Four components come with the plugin. The first is a connector called "Eno Vn", whose job is to connect to eno.vn. The other three are skills, each written for one kind of request:

- chat-and-offers, for conversations with buyers and sellers
- find-a-rental, for finding a place to rent in Vietnam
- sell-on-eno, for listing and managing what a shop offers

The connector supplies the link to the marketplace, while the three skills divide the work by purpose: talking, renting and selling.